An analyst at a regional medical group has been told to set up an AI workflow that follows the group's own rules. A generic setup would not fit, and starting from a blank page looks slow. Anthropic offers sample skills for Claude in healthcare for this situation. On its Claude healthcare solutions page, Anthropic describes them as a starting point for customizing workflows, not as finished products. The analyst would begin with a sample skill and then adapt the workflow using three things that belong to the organization: its policies, its data and its use cases. Anthropic lists the sample skills under "Made for healthcare," alongside Claude's ability to connect to the CMS Coverage Database, ICD-10, the NPI Registry or PubMed.